**`BetaCurrency` is only used for my Managed Agents session budget, so I figured it sits beside `BetaManagedAgentsBudget` in the Rust crate. Am I wrong?**

You're one level too deep. The Anthropic Rust SDK keeps the money types, `BetaMonetaryAmount` and `BetaCurrency`, directly in `anthropic::types::beta`. The Claude Managed Agents session types are in the `sessions` module beneath it: `SessionCreateParams`, `BetaManagedAgentsBudget` and `BetaManagedAgentsSessionAsyncToolsParams` all come from `anthropic::types::beta::sessions`. A session with a budget therefore imports from both places:

```rust
use anthropic::types::beta::sessions::{
    BetaManagedAgentsBudget, BetaManagedAgentsSessionAsyncToolsParams, SessionCreateParams,
};
use anthropic::types::beta::{BetaCurrency, BetaMonetaryAmount};
```

The two groups meet in `BetaManagedAgentsBudget::limit(cap)`, where `cap` is a `BetaMonetaryAmount` whose amount is a string of cents (`"500"` is $5).